A user profile event in the Claude API's organization webhooks beta carries IDs, not the profile or the enforcement action itself. `data.id` is the profile's ID, and `data.enforcement_action_id`, which starts with `enac_`, is the action's ID. Delivery of these events isn't live, but handlers can be built from this format:

```json
{
  "type": "event",
  "id": "whe_4f2a9c1e7b3d5a8f0e6c2b9d1a7f3e5c",
  "created_at": "2026-10-15T17:02:41Z",
  "data": {
    "type": "user_profile.enforcement_action_opened",
    "id": "uprof_011CZkZCu8hGbp5mYRQgUmz9",
    "enforcement_action_id": "enac_011CZkZEq4TnWb7xLfRgPm2v",
    "organization_id": "org_011CZkZBj9RsYd3wNcHvKq6t"
  }
}
```